**Q: If I set `default` to `"allow"` in srt and the network is locked down, a command can't affect anything outside the sandbox, can it?**

It can. The Anthropic Sandbox Runtime (`srt`) README warns that `"allow"` stops a command from reaching other hosts, but not from writing a file that later runs outside the sandbox, such as a shell startup file.

The top-level `default` option decides what happens to whatever no configuration section names. It takes `"deny"` (the default) or `"allow"`. The `"allow"` value is macOS only and needs `network.default: "deny"`, the only value that key takes. The README's network-only recipe for macOS looks like this:

```json
{
  "default": "allow",
  "network": {
    "default": "deny",
    "allowedDomains": ["github.com"],
    "deniedDomains": []
  },
  "filesystem": { "denyRead": [], "allowWrite": [], "denyWrite": ["~/.aws"] }
}
```